**Mail certificates from your own authority in self-hosted Managed Agents**

A mail server whose certificate was issued by your own certificate authority can block risk detection email if the self-hosted Claude Managed Agents server doesn't trust that authority. You can set the server up to trust it, or replace the certificate with one from an authority that the server does trust, and then restart. The log text that identifies this situation is `the certificate is signed by an authority this host does not trust`.